**My Admin API key creates workspaces through Terraform just fine. Why not service accounts and federation rules?**

Those endpoints require an `org:admin` token, and an Admin API key doesn't qualify. On the Claude API, this applies to five resource types in the Anthropic Terraform provider:

- `anthropic_service_account`
- `anthropic_workspace_service_account`
- `anthropic_federation_issuer`
- `anthropic_federation_rule`
- `anthropic_federation_rule_workspace`

There are two ways to get a suitable token: a federation profile whose rule has the `org:admin` scope, or a login made with `--scope org:admin`. A workspace-scoped Developer API key is no substitute, as it's refused for these resources too. Workspaces belong to a different group that does accept an Admin API key, which explains the mismatch you saw.